An IT administrator at a bank has been told that Anthropic's financial services repository has something for rolling Claude out in the firm's Microsoft office suite. He searches the plugin folders and finds nothing that fits.

He is looking in the wrong place. In anthropics/financial-services, the admin tooling for the Microsoft 365 add-in sits in its own top-level directory, `claude-for-msft-365-install/`, and it is separate from the FSI (financial-services) plugins under `plugins/`.

Another top-level directory, `scripts/`, holds the repository's tooling, including `deploy-managed-agent.sh`, `check.py`, `validate.py`, `orchestrate.py` and `sync-agent-skills.py`. If he ends up contributing a change, two of them matter straight away: `python3 scripts/check.py` is run before committing, and `python3 scripts/sync-agent-skills.py` propagates skill edits from `vertical-plugins/` into the agent bundles.